`deletion_protection` is the Anthropic Terraform provider argument that you turn off before destroying or replacing a protected resource. Set it to `false` and apply that single change on its own:

```hcl
deletion_protection = false
```

With that apply done, destroy or replace the resource. If you replaced it, finish by setting `deletion_protection = true` again and applying once more.